**I inherited an older MCP tunnel in Claude Enterprise. Its page looks unlike our newer tunnel's page, and I can't see where connect tokens are listed. Am I missing a permission?**

The missing section reflects the tunnel's origin. In claude.ai, a tunnel whose page has no **Connect tokens** section comes from the MCP tunnels research preview. A **Beta** badge or **Beta token** on the page also marks a research preview tunnel.

The fix is to follow the procedure for upgrading from research preview. Check which release the install runs as well: the current troubleshooting steps apply to a research preview tunnel only on release 3.0.0 or later. On an earlier release, upgrade from research preview or contact your Anthropic account team.